Double-counting is the risk when an owner has two vendors connected in one category, so skills in Anthropic's small-business plugin are told never to sum the same figure across two connectors. Cash balances, revenue totals and AR figures come from just one of them: the one the owner names as the run's source of record, which the output identifies. Both connectors are still read for whatever each uniquely holds. The plugin's connector-neutrality file sums this up as "read both, total from one."